**In my TypeScript code I check `block.type === "text"` before logging Claude's reply. What's the counterpart in Java?**

The Anthropic Java SDK expresses that check with `block.text().ifPresent(...)`. A Claude response carries its output as content blocks, which you get from `message.content()`. For each block, the lambda given to `ifPresent` runs only when the block is a text block, so other blocks are passed over without an explicit `if`.

```java
Message message = client.messages().create(params);
for (var block : message.content()) {
    block.text().ifPresent(textBlock -> IO.println(textBlock.text()));
}
```

Notice that `text()` appears twice. The first call, on `block`, picks out the text block, and the second, on `textBlock`, returns the text that `IO.println` prints.